**A response that calls `wait` and another tool together**

One message has to answer every call in a Claude API response. If Claude calls `wait` alongside another tool, delaying the wait's answer would delay that tool's first result too, so reply without pausing. Server tool calls and MCP connector calls with no result count here. Reply at once as well when nothing is running. Only otherwise do you leave the call unanswered until a result is ready, the user writes, or the time limit passes, whichever comes first. That pause is called holding a wait call, used with async tools on models that support them.